`CLAUDE.md` files and the rule files matching `.claude/rules/*.md` give a Claude Agent SDK agent persistent context about a project: coding conventions, build commands, architecture decisions and other instructions. The SDK loads them into context at session start when the setting sources option, which selects the filesystem settings to read, includes `"project"`. That option is `setting_sources` in Python and `settingSources` in TypeScript. Once the files are loaded, the agent follows the project's conventions without the prompt having to restate them.

```python
from claude_agent_sdk import ClaudeAgentOptions

options = ClaudeAgentOptions(setting_sources=["project"])
```